"It was really changing the way that I was working," said Jordan Christensen, who is League's SVP of Data and AI Engineering, about an Anthropic model picked up on the day it came out. Christensen also described being "unlocked even further" by it. The model was Claude Fable 5, and the comments appear in Anthropic's case study on how the healthcare company League uses Claude Enterprise.